**The `limit` parameter of List RBAC Roles**

`limit` is an optional numeric query parameter on the Claude API endpoint List RBAC Roles (`GET /v1/organizations/rbac_roles`), which is open to Claude Enterprise organizations only. It sets how many items the endpoint returns per page. When `limit` is omitted, the default of `20` applies. The minimum is `1` and the maximum is `1000`.

```bash
curl "https://api.anthropic.com/v1/organizations/rbac_roles?limit=100" \
    -H 'anthropic-version: 2026-10-21' \
    -H "Authorization: Bearer $ANTHROPIC_API_KEY"
```